A tax-form helper's cost dashboard multiplies input price by 0.1 for every cached token, whichever Claude model handled the request. Since the team added newer models, the estimates have run high.

The formula is wrong for some of them, because prompt cache reads are priced as a share of base input that varies by model:

- **10%** on most models, including Claude Opus 4.5 ($0.50 per million tokens against $5 input).
- **5%** on Claude Opus 5.6, Opus 5.5, Sonnet 5.6 and Sonnet 5.5.
- **2.5%** on Claude Fable 5.2, Fable 5.1, Mythos 5.2 and Mythos 5.1.

At $4 input, an Opus 5.6 cache read works out to $0.20 per million tokens, half what the dashboard shows; Fable 5.2 at $8 input also comes to $0.20. The dashboard needs a multiplier stored per model.